Tenant restrictions in Claude for Government suit networks where people may hold accounts in more than one agency's tenant. A contractor who supports several agencies is the typical example. The feature works through an allowlist header that the agency's proxy adds to outbound requests, and Claude for Government refuses requests from tenants outside that list. An agency uses it when work done from its network needs to stay within its own tenant.